**Q: What's inside `spend_limit` when the Claude API approves an increase request, and how can I tell it applies to one person?**

The `spend_limit` object in the Approve Spend Limit Increase Request response is a configured cap on metered spend for one scope and period. It has `"type": "spend_limit"` along with `id`, `amount`, `auto_raise`, `created_at`, `currency`, `is_enabled`, `period`, `scope` and `updated_at`.

Look at `scope`, a tagged union on `type`, to see what the limit covers. A per-user limit has this shape:

```json
"scope": {
  "type": "user",
  "user_id": "user_01WxYzAbCdEfGhJkMnPqRsTu"
}
```

The `amount` is a string in the minor unit of `currency`, so `"50000"` is $500.00 in USD, and `null` means no numeric cap is configured at this scope. The limit's `id` has the form `spl_...`.